**I added a package to my plugin's `package.json` and forgot to regenerate the lockfile. Will Claude Code work out a version for it? I also use `overrides`, if that matters.**

Both things stop the install. Claude Code's automatic plugin dependency install uses frozen resolution: it installs exactly the versions pinned in the lockfile, and it skips the install when `package.json` and the lockfile don't list the same dependencies. Bring the two files back in line before you ship.

As for `overrides`, a plugin whose `package.json` sets npm `overrides` gets no install from an npm lockfile (`npm-shrinkwrap.json` or `package-lock.json`). Bun has a parallel rule: a plugin that sets `patchedDependencies` gets no install from `bun.lock`.